**Helm, Docker Compose and the quickstart for an MCP tunnel stack**

Helm and Docker Compose are the two ways to deploy the tunnel stack (cloudflared plus Anthropic's proxy) for MCP tunnels on Claude Platform, a research preview that reaches private Model Context Protocol (MCP) servers. Helm, using the Anthropic Helm chart, installs on a Kubernetes cluster. Docker Compose installs on a single host such as a VM and also suits local testing. The quickstart combines Docker Compose with a sample MCP server and is the shortest path to a working tunnel; newcomers should begin there before configuring a production deployment.